The token that `ant auth login` obtains carries a fixed binding: one organization and at most one workspace on Claude Platform. `ant` is the Anthropic CLI, and this command is its interactive browser sign-in. The Claude API returns only resources that belong to the token's workspace. An agent, session or file created under another workspace is therefore invisible to that token, and this mismatch is the usual reason a resource appears to have disappeared. `ant auth status` shows the active workspace.